`client.beta.compliance.review.cases.list()` is the Python SDK method that lists Safety Cases, the cases about flagged messages that Anthropic sends an organization. It belongs to the beta Safety Cases API, part of the Compliance API. On Claude Platform, the client authenticates with a Console Admin API key stored in `ANTHROPIC_ADMIN_KEY`. A `for` loop over the result fetches further pages by itself, so `limit=100` sets the size of each page and doesn't cap the total.

```python
import os
import anthropic

client = anthropic.Anthropic(api_key=os.environ["ANTHROPIC_ADMIN_KEY"])

cases = client.beta.compliance.review.cases.list(
    updated_at_gte="2026-11-23T18:15:34Z",
    order_by="updated_at",
    order="asc",
    limit=100,
)

for case in cases:
    print(case.id, case.status.type, case.updated_at)
```